**How thinking blocks go missing by accident**

A serializer that skips empty values is risky for preserved thinking on the Claude API, where each replayed `thinking` block is linked to the one before it. Omitting only the empty `thinking` field of a retained block leads to a 400, while skipping the whole empty block leaves a gap in the chain. Gaps also arise from discarding unknown block types, filtering on `type == "thinking"`, losing the `signature_delta` in a custom stream parser, or stripping and retrying without recording it. The chain check reports such a gap as `predecessor_missing`.